Drone photographers check flying conditions with a Python assistant, and they want it to reach their shoot calendar once a booking question comes up. The beta for adding an MCP connector server mid-conversation handles this on Claude Opus 5.6. The call goes through `client.beta.messages.create`, the existing weather tool stays in `tools`, and a system message carrying the `mcp_toolset` follows the user turn:

```python
client = anthropic.Anthropic()

response = client.beta.messages.create(
    model="claude-opus-5-6",
    max_tokens=1024,
    betas=["inline-tools-2026-09-15", "mcp-client-2026-09-15"],
    mcp_servers=[{"type": "url", "url": "https://mcp.example.com/calendar",
                  "name": "calendar", "authorization_token": "YOUR_TOKEN"}],
    tools=[{
        "name": "get_weather",
        "description": "Get the current weather for a location.",
        "input_schema": {
            "type": "object",
            "properties": {"location": {"type": "string", "description": "City name"}},
            "required": ["location"],
        },
    }],
    messages=[
        {"role": "user", "content": "Which shoots are booked on Friday?"},
        {"role": "system", "content": [{
            "type": "tool_addition",
            "tool": {"type": "tool_definition",
                     "definition": {"type": "mcp_toolset", "mcp_server_name": "calendar"}},
        }]},
    ],
)
```

Send only one `mcp-client` header, and confirm that your platform accepts it. Because `tools` is not edited, the cached prefix stays intact.